GetWhys is a plugin listed in the Claude marketplace on claude.com. According to its listing, it grounds marketing, sales, and go-to-market work in what real buyers said. The material it draws on belongs to the user: their GetWhys interviews, their personas, and their messaging frameworks. Go-to-market, often shortened to GTM, is named alongside marketing and sales as one of the three kinds of work the plugin supports.